**Three Routes to One Migration: Conventional, Offshore and Claude Code**

A Korean construction company needed to move its 20-year-old project management system, which covered everything from winning an order through final settlement, onto a modern stack. The deadline was fixed and the budget was tight. Anthropic's case study on LG CNS, the IT services company that delivered the project, sets out three routes.

| Route | What the case study reports |
|---|---|
| Conventional delivery | It would have taken at least twice the available time and money, at an estimated cost of several billion Korean won. |
| Offshore development | It did not change the math, because dozens of developers writing in parallel against a poorly documented codebase makes consistency harder. |
| LG CNS with Claude Code | The multi-billion-won rebuild was delivered in seven months, between November 2025 and June 2026, at roughly 50% of the cost of a conventional rebuild. |

Only the third route was carried out, and the new system went live in June 2026. Claude Code, the tool used for it, is the engine of LG CNS Build Factory, a turn-key software development service for modernizing decades-old enterprise systems at production scale. It is also the standard development approach for the 200 engineers of the LG CNS Build Center.

Hyosup Bae, Director and Head of Build Center, argued that speed is not the whole measure of the result: "The ROI is not simply that we did it faster. The ROI is that we made a previously difficult-to-start project possible." The case study applies the same point to other modernizations that customers had deferred for years over cost, risk and specialist shortages.